Consider a developer who wants a general-purpose assistant on Claude Managed Agents (beta `managed-agents-2026-04-01`) and describes no task that involves the web. That agent should be created without web access through its toolset. The rule is that a web tool is switched on only if the described job needs it, and a broad or open-ended job does not qualify. In the `agent_toolset_20260401` entry, this means `enabled` stays false for `web_search` and `web_fetch`.

```json
{
  "type": "agent_toolset_20260401",
  "default_config": { "permission_policy": { "type": "auto" } },
  "configs": [
    { "name": "web_fetch", "enabled": false },
    { "name": "web_search", "enabled": false }
  ]
}
```